When an IP lawyer receives a draft that fell back on a default setting, they need to know it happened so they can correct it. Anthropic's claude-for-legal IP Counsel Plugin covers this by having its skills report any output that used a default worth tuning. Those reports are how the plugin's description of a user's practice gets better over time instead of staying fixed. The document being refined is the practice profile, the file at `~/.claude/plugins/config/claude-for-legal/ip-legal/CLAUDE.md`.